**Do I need a SEP number and working group approval before an MCP pre-review?**

You need neither. A pre-review is an early discussion that gives authors feedback on an unfinished Model Context Protocol (MCP) proposal. Its entry in the SEP review queue can link to an early proposal anywhere, such as a working group repository or an extension repository. The proposal does not yet need a SEP number or the approval of its sponsoring group.

Formal review is stricter: that kind of entry links to the SEP pull request in the specification repository. Also note that a pre-review is requested by a working group lead or Core Maintainer.